The Etherscan connector for Claude has five suggested uses in its marketplace listing: investigating wallets and transactions, inspecting and auditing contracts, tracing token flows, monitoring gas, and answering onchain questions in plain language. The listing adds that these tasks can be done "across every major EVM network from one connector," where EVM networks include Ethereum, Arbitrum and Base.